**Could someone sketch, in Python, how to collect tools from several MCP clients into one list?**

Loop over the clients, call `list_tools()` on each, and extend a shared list. This pseudo-code follows Model Context Protocol (MCP) Python SDK patterns:

```python
# Pseudo-code using MCP Python SDK patterns
available_tools = []
for client in app.mcp_clients():
    tools_response = await client.list_tools()
    available_tools.extend(tools_response.tools)
conversation.register_available_tools(available_tools)
```

Each MCP client holds the connection to one server, so the loop covers every connected server. The `tools` attribute of each response supplies that server's tools, and the last line registers the combined list with the conversation so the language model can access it. Treat the snippet as pseudo-code, where `app` and `conversation` stand for parts of your AI application.